Under `agent_identity.wag`, the setting for workload authorization grants (beta) in self-hosted Claude Managed Agents, `client_id` is not available in every release. A release that lacks `client_id` can't start if it is set. Grants let the server get an OAuth access token for each agent from an authorization server. When planning a rollback, confirm whether the older release has this option, and leave it unset in that release's configuration if it doesn't.